**Q: If I configure the Claude add-in for Excel, PowerPoint, Word and Outlook in the Enterprise Admin Console, every employee using it is bound by my settings, correct?**

No. Admins do manage the Claude for Microsoft 365 add-in's settings in the Enterprise Admin Console, but those settings apply only to members who sign in to that organization. Members are able to change the add-in's connection, or to log in with another paid account. Anthropic gives an example of what follows: when a member logs in with a personal plan, their prompts and document content go to Anthropic. These limits come from Anthropic's November 20, 2026 changelog entry, which announced console management of the add-in as a beta.